ListAgentVersions (`GET /v1/agents/{agent_id}/versions`) lists the versions of one agent in the Claude Managed Agents beta. Two other list operations sit beside it: ListAgents returns agents, and ListSessions returns sessions as a paginated list.

```
GET /v1/agents/{agent_id}/versions    ListAgentVersions
GET /v1/agents                        ListAgents
GET /v1/sessions                      ListSessions
```

Their Python and TypeScript SDK methods are `client.beta.agents.versions.list`, `client.beta.agents.list` and `client.beta.sessions.list`.